Yuki's procurement bot keeps failing to open `purchase-order.md`. Its stored file list for the skill still includes the file, but a fresh look at the folder on the Model Context Protocol (MCP) server no longer shows it. She has added retries, which change nothing.

SEP-2640, the MCP Skills Extension (Final, created 2026-04-23), explains the symptom. A file present in a skill's `resources` manifest but absent from a `resources/directory/read` result is one the server no longer serves, and reading it will fail. The recovery is to refresh the skill's entry with `skills/get`:

```json
{
  "jsonrpc": "2.0",
  "id": 5,
  "method": "skills/get",
  "params": {
    "uri": "skill://pdf-processing/SKILL.md"
  }
}
```

Yuki should replace the retries with that refresh. A changed `resources` set revokes any persisted content-bound approval, which must then be obtained again.